A recipe-planning app built on the Claude API is about to appear in a popular newsletter, and its developer wants to know whether the traffic will fit. Her current method is a spreadsheet of request counts copied from server logs, which says little about how close the app runs to its ceiling.

The Claude Console already has this view. Its **Usage** page, at `platform.claude.com/spending/api-usage`, shows token charts and request charts, and it adds two separate rate limit charts. A rate limit is the maximum an organization can use the API over a defined period of time.

With those two charts she can see how much headroom remains for growth, identify the times when the app might be hitting peak use, work out which rate limits to request before the newsletter goes out, and learn how to improve her caching rates.